After an acquisition, a travel-expenses product has one engineer maintaining Claude calls in TypeScript, C#, Go, Java and PHP. She keeps copying a request from one language to another and losing track of where the answer's type belongs. Each Claude SDK supports JSON outputs, the structured outputs feature that holds Claude's reply to a schema, but each accepts the type in its own spot.

- TypeScript takes a wrapped Zod schema: `output_config: { format: zodOutputFormat(Schema) }`.
- C# takes the class or record as the type argument of `Create<T>()`.
- Go takes a struct pointer in `OutputConfig.Format.Schema`, written `Format: anthropic.BetaJSONOutputFormatParam{Schema: &contact}`. This is in beta and uses `client.Beta.Messages.New`.
- Java takes the class on the builder: `.outputConfig(MyClass.class)`.
- PHP takes the class name: `outputConfig: ['format' => MyClass::class]`.

In all five languages, the helper sets the request's `output_config.format` field and parses the response into the type.